**Checking that every ELA tier keeps the same sub-skills**

All three tiers of a differentiated ELA lesson must keep every learning component in scope, and a list of sub-skills is used to check this. Where the list comes from depends on grade. From grade 3 upward, Claude drafts it from the standard statement, because the Learning Commons Knowledge Graph does not yet hold those components. For a K-2 standard, as many as 5 descriptions are retrieved with the standard's stored identifier:

```
find_learning_components_from_standard(caseIdentifierUUID)
```

This grade split is specified by the `k12-lesson-differentiation` skill in anthropics/k12-teacher-skills.